`/cma-onprem/` path rules and a Kubernetes dispatcher's `ANTHROPIC_BASE_URL` are the two places to look when requests to a new self-hosted Claude Managed Agents release fail after an upgrade from 0.16.0 or earlier. A proxy or firewall with rules for `/cma-onprem/` and none for `/cma-server/` doesn't cover the paths that the new release calls. The dispatcher, which manages sandboxes, has a separate problem: if its `ANTHROPIC_BASE_URL` answers with a redirect, the new version doesn't follow it.